**Letting a CI system prove who it is to the Claude API**

Priya runs the build pipelines at a logistics firm. Her jobs on GitHub Actions already receive signed identity tokens, and she wants her Anthropic organization to trust whoever signs them.

The Claude API handles this through workload identity federation. Its Create Federation Issuer endpoint, `POST /v1/organizations/federation_issuers`, registers an external OIDC (OpenID Connect) issuer, meaning an identity provider, that Anthropic will trust in her organization for the RFC 7523 jwt-bearer grant. The call needs an OAuth access token with the `org:admin` scope, and Admin API keys are not accepted.

```bash
curl https://api.anthropic.com/v1/organizations/federation_issuers \
    -H 'Content-Type: application/json' \
    -H 'anthropic-version: 2026-10-21' \
    -H "Authorization: Bearer $OAUTH_TOKEN" \
    -d '{
          "issuer_url": "https://token.actions.githubusercontent.com",
          "name": "github-actions"
        }'
```

The response is a `FederationIssuer` object whose `type` is `"federation_issuer"`. It is the organization's record of the trusted provider and carries its own `id`.